Aggregation mixups such as mean versus sum, unfair grading and unwired tools are measurement failures of a kind that has ruined hill-climbing runs without announcing itself. To rule them out, an eval for a Claude-powered app has to clear a set of checks before the first round is spent. `/claude-api hillclimb` groups these as Step 0.5, under the heading "Prove the eval can be climbed".